Between two press runs, a print shop owner has a few minutes to judge whether a batch of potential business customers is worth his week. He will not open a spreadsheet to find out.

The output template of the lead-finder skill, part of Anthropic's Small Business plugin, tells Claude to put the top 10 prospects directly in the chat summary under the heading "Start with these". The template reasons that ten is what an owner will actually read before deciding whether the list is any good. Each entry gives the company, its size and location, the signal (the event that makes now a good time to reach out) with its date and source, and the contact:

```
1. **<Company>** — <size, location> · <the signal, with date and source>
   <Contact name, title, how to reach them>
```

The full list arrives separately as an XLSX file.